A museum replays saved visitor chats in bulk to try out a reworded system prompt for its exhibit guide on Claude Fable 5.2. The bulk run finishes without complaint, yet the same continued chats return 400 errors when sent live.

The bulk run used the Message Batches API, which is an exception to the per-model results of the prefix check. That check invalidates thinking blocks when `system`, `tools`, or an earlier message has changed since Claude produced them. An ordinary request to Claude Fable 5.2 that fails it, with `prefix_mismatch_behavior` unset, is rejected with a 400. A batch item that leaves this beta setting unset gets no error, and the API can drop the failing blocks.

A successful batch therefore doesn't show that the saved thinking was still valid. The museum should build `system` once per conversation and resend that copy each time.